Rows in the errors sidecar of a Claude app eval accumulate and are not rewritten, since the file is append-only across resumes. A `(case, rep)` pair, one repetition of one test case, shows up there once for each failed attempt. Whenever the call completed, the row also carries that attempt's `model` and `usage`. If the same pair later succeeds and lands in `results.jsonl`, that success supersedes the pair's error rows.